`jwks.discovery.discovery_base` is an optional string in the `anthropic_federation_issuer` resource of the Anthropic Terraform provider, set when the discovery URL differs from the resource's `issuer_url`. Alongside it, `jwks.discovery` accepts `ca_cert_pem`, an optional custom certificate authority (CA) in PEM format used for TLS verification of the JWKS fetch. The same `ca_cert_pem` option is available under `jwks.explicit_url`, where it sits next to the `url` of the JWKS endpoint.